Seeing everything a Claude API call returned takes two statements in a top-level-statement C# program. The first awaits the request directly at file level in `Program.cs`; this works the same for the Anthropic C# SDK's non-beta `client.Messages.Create` and its beta counterpart `client.Beta.Messages.Create`. The second prints the entire returned object, with no need to pick out fields first, using `Console.WriteLine`.

```csharp
var response = await client.Beta.Messages.Create(new MessageCreateParams
{
    Model = "claude-opus-5-6",
    MaxTokens = 4096,
    Betas = ["<beta-flag>"],
    Messages = [ new BetaUserMessageParam { Content = "..." } ],
});

Console.WriteLine(response);
```